**Mixed toolset here: one lookup returns instantly, one job runs four minutes. How should the dispatcher treat each under Claude's async tools in Python?**

Split them by speed. A quick tool runs inline and gets a final `tool_result`, as in any Messages API tool call. For the slow one, hand the work to a background thread, record it under the `tool_use` id, and reply at once with `status: "running"`:

```python
from concurrent import futures

executor = futures.ThreadPoolExecutor()
running = {}  # by tool_use id

def start_slow(tool_use_id, package):
    running[tool_use_id] = executor.submit(run_tests, package)  # run_tests is your slow function
    return {"type": "tool_result", "tool_use_id": tool_use_id,
            "content": f"Started the tests of {package}. They are still running.",
            "status": "running"}
```

The dict matters because the API doesn't report which calls are running. You need the id later to send the call's final result. The request also has to declare the wait tool in `tools`.